To see where a creative budget is going, a team can break down credit usage by team member, model, or project in Higgsfield AI. The platform's Claude Marketplace listing groups this tracking with its other collaboration features under "Create as one team," which include shared projects, clear roles, and credits pooled across the team.